Healthcare teams that want to keep Claude away from Slack channels and systems holding protected health information (PHI) can rely on admin decisions about where it works and what it reaches. Admins can leave it off by default, turn it on only for approved channels, disable direct messages (DMs), and scope connectors channel by channel. Anthropic described these settings in September 2026 for Claude Tag, its beta Slack teammate.